A plugin's organization-wide installation value can change without any Compliance API Activity Feed event naming that plugin. In a Claude Enterprise organization, this occurs when the plugin inherits its marketplace's default installation setting and that default is changed, for example through the Plugins API. However many plugins inherit the default, the feed gets a single event for the change, `marketplace_updated`.